Claude Duet, Anthropic's research-preview agent powered by Opus 5.5, asks the user before it carries out sensitive operations. Sending messages and paying are the examples Anthropic gives. The user can also see what Claude Duet has already done and what it is doing at the moment, and can steer it.